# Troubleshooting sign-in on Claude Desktop for Claude for Government

Four symptoms come up around sign-in on managed Claude Desktop devices in a Claude for Government deployment. Each has a different cause.

**The sign-in screen has no "Sign in with your organization" option.**
The managed configuration did not get to the app. Look in the device management console to confirm delivery, then read the diagnostic report from the app's Help menu. After correcting the problem, fully quit the app and open it again.

**Every launch brings a prompt to apply settings.**
Have the user read the Gateway base URL before responding. The user should select Allow only when that address is on the agency's own Claude for Government host. The lasting fix is to deliver the bootstrap address machine-wide, which stops the prompt across the fleet. The bootstrap address is the value that points Claude Desktop at Claude for Government instead of claude.ai.

**Sign-in halts on a Microsoft page titled "You cannot access this right now".**
A Conditional Access policy blocked the attempt. Send the case to the agency's identity team, which resolves it. No setting in Claude Desktop or in the Claude for Government portal changes this result.

**The app reports "Your session has expired".**
This message is expected behavior. It appears after the idle timeout set by the tenant, which is the agency's Claude for Government deployment. The user signs in again, and the app reconnects.